**Done dictating in Claude for Excel. How do I stop?**

*And can I stop without sending?*

You have two ways to end dictation in Claude for M365, and they do different things. Clicking the microphone icon a second time stops listening, and the transcribed text stays in the composer. Pressing Enter stops listening and sends the prompt in a single step. Click the microphone if you want to stop without sending, and press Enter when the spoken prompt is ready to go. Both apply in desktop Excel, PowerPoint, Word, and Outlook for organizations on direct Claude authentication, which are the only setups where dictation is available.